Recency is the highest-priority factor, weighted at 30%, in the discover-brand source ranking of Tribe AI's Brand Voice plugin. It rests on the reasoning that more recent sources are more likely to reflect the current brand voice. A document updated within the last 6 months scores 1.0, one updated within the last year scores 0.7, one updated within the last 2 years scores 0.4, and anything older than 2 years scores 0.1.